# Charters for MCP Working Groups and Interest Groups

The Model Context Protocol (MCP) community has two kinds of chartered groups: working groups and interest groups. Each group has a charter, a document that describes that particular group, and every charter must follow the official MCP group charter template. The obligation covers both kinds of group alike.

**What a charter contains.** Five subjects belong in a charter: the group's mission, its scope, its leadership, its membership and its operations. A charter records only these. The rules set out in "Working Groups and Interest Groups" apply to every group, so a charter does not repeat them. A reader who wants to know what one group is for and who leads it reads that group's charter, while a reader who wants the rules common to all groups reads "Working Groups and Interest Groups".

**One template, two kinds of group.** Working groups and interest groups share a single template. The difference is handled with a marker: a template section labeled **(WG only)** is required when the charter is for a working group and optional when it is for an interest group. Despite the word "only", an interest group is permitted to fill in such a section.

**Where the template comes from.** The template was adopted by SEP-2149. SEP stands for Specification Enhancement Proposal. A change to the template is made by a Process SEP, and the same mechanism changes the rules in "Working Groups and Interest Groups".